An NDA connected to M&A, employment or investment gets stopped and routed to Legal, because the triage is meant for commercial MNDAs only. That screen is the last of three questions Claude asks about a unilateral NDA. The earlier two establish whether the user alone is disclosing confidential information and whether the disclosure is limited and specific, like handing technology to a vendor who will work on it. Together they form the one-way NDA questionnaire in the nda-review skill of Anthropic's commercial-legal plugin.